**Too much text in PDFs, cited documents or search results (Claude Messages API)**

Sending less text is the remedy when the Claude Messages API rejects a request over the amount of text in its documents. The rejection, with HTTP status 400, happens if the PDFs in the request contain too much text. It also happens if the cited documents and web search results could be split into too many sentences. Both situations share one code:

```
error_code: "document_text_limit_exceeded"
```